**Worked example: choosing scopes for a Zoom meeting quality report**

A developer wants a report on how Zoom meetings went and looks up each dashboard endpoint in the granular OAuth scopes reference of the partner-built Zoom plugin, which lives in Anthropic's knowledge-work-plugins repository. That reference lists the scope, or permission string, that each endpoint needs. The developer works with the `:admin` variants, and every scope named here is also listed with `:master`.

The report begins by finding meetings and their attendees through List meetings, Get meeting details and List meeting participants. It adds Get meeting quality scores, then List meeting participants QoS (quality of service) and Get meeting participant QoS, which have separate scopes for the list call and the single-participant call. Get post meeting feedback completes it. In that order, the scopes are:

```
dashboard:read:list_meetings:admin
dashboard:read:meeting:admin
dashboard:read:list_meeting_participants:admin
dashboard:read:meeting_quality_score:admin
dashboard:read:list_meeting_participants_qos:admin
dashboard:read:meeting_participant_qos:admin
dashboard:read:post_meeting_feedback:admin
```

Each extension of the report brings another scope. Meeting sharing/recording details need `dashboard:read:meeting_sharing`. List client meeting satisfaction uses `dashboard:read:meeting_survey`. Client feedback on Zoom meetings is split between `dashboard:read:list_meetings_feedback` for the list endpoint and `dashboard:read:meeting_feedback` for the get endpoint.

Covering webinars as well would add `dashboard:read:post_webinar_feedback` for Get post webinar feedback, plus the two webinar QoS scopes: `dashboard:read:webinar_participant_qos` for one participant and `dashboard:read:list_webinar_participants_qos` for the list. These extra scopes also take `:admin` or `:master`.